`agentpolicy promote --profile <name>`, part of the openshell-policy quickstart in anthropics/claude-quickstarts, prints the grants that sessions were given and then used. The output is a diff of the starting policy `policy.yaml`, proved inside the ceiling, the signed maximum of network access for that kind of agent. A person should read the diff, because it changes what every later session of that kind of agent starts with, on the word of the sessions that asked. Adding `--apply` works the plan out again and writes it, so read `git diff` before you commit.